The alert template at a smart thermostat company says "Someone modified a security setting" every time a sign-off in its Claude organization ends without human input. Admins keep replying that they did nothing, and the developer wants wording that is accurate.

The trigger is an `org_security_control_attestation_updated` activity with `action` `lapsed`, from the Activity Feed of the Compliance API. An attestation is the value an organization records for a control on the Security posture page, and `lapsed` means that the check result or the control's current value differs from the one the attestation was saved against. That does not prove a setting changed: the current value can differ with every setting untouched, for example when Anthropic rewords it. A more accurate template reads, "The attestation for this control ended because the check result or current value no longer matches what was attested," and includes the `control` identifier.